Events from a Claude Managed Agents session can reach stdout one by one, as each arrives, which is how you observe a session that is still in progress. Reading the conversation once the agent has replied is done with `ant beta:sessions:events list`. Live watching in the `ant` CLI is done with the stream command, `ant beta:sessions:events stream`, run against the session's ID:

```bash
ant beta:sessions:events stream --session-id <session_id> --format jsonl
```